Expecting a subagent's finished output in the response to the call that launched it is a mistake in a coding agent built so that the Claude Fable 5.1 lead can keep working. That launch call returns right away, before the delegated job is complete. The application running the agent waits until the output is ready and then sends it to the lead through a different route: a later message with the `user` role.